A warehouse tool calls the Claude API once every three hours to summarize stock movements, always with the same long product catalog at the front of the prompt. The developer turned on the longer storage option for that catalog, but every run still processes it from scratch.

Three hours is beyond what Claude's prompt caching can bridge alone. Its two lifetimes (TTLs) are 5 minutes and 1 hour, the latter set with `"cache_control": {"type": "ephemeral", "ttl": "1h"}`. Once requests sharing a prefix start more than an hour apart, neither TTL helps directly, since the entry is gone before the next request begins.

Two options remain. The developer can re-warm the cache on a schedule, known as pre-warming, so that an entry exists when the real request arrives. Alternatively, he can accept the cold miss on each run.